A wildlife rescue worker wants to post on Mastodon about an injured fox, with a photo of the wound. He is unsure whether to put a short notice in front of the text, treat the picture as sensitive, or both, and what people on his server expect.

The `mastodon-content-warning-review` skill is built for that kind of question. It comes in Mastodon Posts Skills - Automations.app, a plugin in the Claude marketplace made by Automations.app. According to the listing, the skill drafts accurate, respectful Mastodon content warnings, abbreviated CW. It also distinguishes four things from one another: CW text, sensitive-media treatment, local expectations and true confidentiality boundaries. In the rescuer's case, the notice is a matter of CW text, the photo is a matter of sensitive-media treatment, and his server's habits fall under local expectations.